A novelty fortune machine prints Claude's words on a receipt printer as they arrive, and ink on paper cannot be taken back. Its builder worries about enabling automatic retries on another model: if a second model steps in halfway, would the printed half have to be thrown out?

With server-side fallback, a beta on the Claude API (header `server-side-fallback-2026-07-01`), a mid-response handover needs no erasing. The fallback model continues from the text that already streamed, so the printer keeps feeding the same slip. The handover shows up as a `fallback` content block with no deltas, followed by a new `text` block whose `text_delta` events are printed like the earlier ones.

One exception matters for this machine. If the stream's stop reason is `refusal`, no model answered and the text is to be discarded, so that slip should not be handed out.